**Choosing between the SDK iterator and manual cursors in Claude Managed Agents**

Most list endpoints in Claude Managed Agents (beta) return results a page at a time, with a `next_page` cursor (an opaque marker) that points to the following page. You can let an Anthropic SDK follow the cursor or handle it yourself.

**You want every item and write Python or TypeScript.** Loop over the list result. The result itself is the auto-paginating iterator, and it keeps following `next_page`:

```python
agents = [agent for agent in client.beta.agents.list()]
```

**You want every item and use another SDK, such as Go.** Call the separate method through which that SDK exposes its auto-paginating iterator. Looping over the plain result of a call like `client.Beta.Agents.List` covers one page only, so an organization with more agents than fit on a page gets an incomplete list.

**You want to control when each page loads.** Manage the cursor directly. Set `limit` to cap the items per page, read `next_page` from the response and send it as the `page` query parameter of the next request. A `next_page` of `null` marks the end.

**You want to step back a page.** No SDK iterator does this in any language, since auto-pagination is forward-only. Read `prev_page` from the response and submit it as `page`. This currently works on `GET /v1/sessions` alone; other Managed Agents lists do not support backward pagination.